Hannah sells handmade soap and is nervous about letting anything edit her live store. She fears losing her old wording, or waking up to changed prices and hidden products.

The catalog refresh in the `seo-ai-visibility` skill from Anthropic's Small Business plugin has two rules for this. First, Claude is told to save the originals before the first write, as a CSV of the current values, "always, no exception." Second, it is never to touch price, inventory, variants or publish status, because the skill edits how products are described and nothing else.

Both rules appear in the skill's sample batch prompt, which an owner sees before approving:

```
Not touching: prices, inventory, variants, collections, publish status
Reversible: Yes — original values saved to catalog-backup-2026-07-27.csv

Apply these 25?
```

The file name there is the skill's example; the CSV holds the values that were in place before the changes.